**Q: My onboarding job moves on as soon as `programs.efs.status` says `active`, and lets traffic through on `pending` since approval is usually fast. Is that OK?**

Both branches need fixing. On a Claude Platform user profile, `pending` means Anthropic hasn't decided on Enterprise Frontier Safeguards (EFS) for that customer. Keep their requests out of the workspace with EFS on, and check the status again later.

A status of `active` does mean approved, but it isn't the only condition. Continue only once two features, `storage` and `human_review_exemption`, are `active` as well. Have your job check all three values. In the C# and Go SDKs, the status field is `Programs.Efs.Status`.